**Our parent-level Claude token usage report seems to be missing some child organizations. Is that a bug?**

Check whether the missing child organizations have HIPAA readiness enabled. When a parent organization pulls a report across its children from `GET /v1/organizations/analytics/usage`, the Claude API's beta Get Token Usage By Dimension endpoint, any child with HIPAA readiness enabled is left out. The request still succeeds, and the totals reflect only the remaining children.

One case fails outright: if the parent has child organizations and every one of them has HIPAA readiness enabled, the request returns a 400 error. Naming such a child in the `organization_ids[]` filter also returns a 400. Adding `group_by[]=organization_id` breaks the report out per organization, so you can see which children contributed usage.